An API key for Claude on Microsoft Azure AI Foundry can live in the environment and stay out of the TypeScript code. When the `AnthropicFoundry` constructor from `@anthropic-ai/foundry-sdk` is given no value for its `apiKey` option, the option falls back to a default taken from `process.env`. The environment variable that supplies this default is named `ANTHROPIC_FOUNDRY_API_KEY`.